**Why a Claude API cost report can end earlier than requested**

A report without time buckets covers whole hours only, so a requested end of `2026-09-10T14:45:00Z` is reported as `2026-09-10T14:00:00Z`. When no end was requested at all, the report takes whichever comes first, the present moment or 31 days after `starting_at`, and applies the same rounding. Bucketed rows differ: each one ends where its time bucket ends. The boundary is exclusive and appears as an RFC 3339 UTC timestamp in each row's `ending_at` field in Get Cost By Dimension (`GET /v1/organizations/analytics/cost`, in beta).